**Do I have to parse the error text for structured logs?**

*I'm a few weeks into Go and want separate log fields for the HTTP code and the ID of a failed Claude API request. My plan was a regex over the error message. Is there something cleaner?*

Drop the regex. The Go SDK's `*anthropic.Error` has both values as fields: `StatusCode` holds the HTTP status and `RequestID` holds the request's ID. The `err` returned by `client.Messages.New` has to be unwrapped with `errors.As` before you can read them:

```go
_, err := client.Messages.New(ctx, params)
if err != nil {
    var apierr *anthropic.Error
    if errors.As(err, &apierr) {
        log.Println(apierr.StatusCode, apierr.RequestID)
    }
}
```

Read the fields only when `errors.As` succeeds. If it doesn't match, the failure happened at the transport level and isn't an API error response.